**Q: Honestly I'm nervous about this. If I point Claude Cowork at my model after an earnings print, who decides which numbers change?**

You do. In the post-earnings model update workflow, Claude handles the data pull and the cross-referencing, meaning it fetches the release and transcript through the S&P Global connector and compares them with the model in your attached folder. The call on what moves stays with you.

Make that explicit by ending your Claude Cowork prompt with this line:

```
Show me the flags before I touch anything.
```

The flags are the forecast misses and unsupported assumptions that Claude found. Review them first, then make the cell edits in Claude for Excel with the workbook open.